**Getting back to a built-in command after a skill took its name**

In a local terminal session of Claude Code, `/usage` may run a project's instructions instead of the built-in command. That happens when the project's `.claude/skills/` contains a skill named `usage`, since enterprise, personal, and project skills can take over a same-named built-in command. The takeover stops at the name itself and leaves aliases, the command's alternate names, untouched. To run the original built-in command in this case, type its alias, `/cost`.